**The tool loop and the tool runner**

A tool is a function in your program that Claude can ask to use through the Messages API. Using one involves a round trip: the model produces inputs, the matching function runs on them, and the result travels back to the model. The Anthropic TypeScript SDK automates this trip with `client.beta.messages.toolRunner()`, a method in the client's beta namespace. The runner delivers the generated inputs to the correct tool and returns each result to the model.

To describe what a tool accepts, the SDK's helpers take either a Zod schema or a JSON Schema. The Zod route uses `betaZodTool`, which takes a `name`, an `inputSchema`, a `description` and a `run` function:

```typescript
import { betaZodTool } from "@anthropic-ai/sdk/helpers/beta/zod";
import { z } from "zod";

const anthropic = new Anthropic();

const shelfTool = betaZodTool({
  name: "find_shelf",
  inputSchema: z.object({ title: z.string() }),
  description: "Find the library shelf that holds a given book",
  run: (input) => `${input.title} is on shelf B4`
});

const finalMessage = await anthropic.beta.messages.toolRunner({
  model: "claude-opus-5-6",
  max_tokens: 1000,
  messages: [{ role: "user", content: "Where can I find Moby-Dick?" }],
  tools: [shelfTool]
});

console.log(finalMessage.content);
```

Awaiting the runner yields the final message, and the answer sits in its `content`.

The helper lives inside the package that `npm install @anthropic-ai/sdk` adds, which serves both JavaScript and TypeScript (5.0 and up). The constructor above receives no `apiKey` because the client falls back to the `ANTHROPIC_API_KEY` environment variable; passing `apiKey: process.env["ANTHROPIC_API_KEY"]` spells out that same default.